Human validation of every finding is what makes AI-assisted protocol review a low-risk way to speed up work, in Anthropic's view. Reviewers receive structured summaries that cite the relevant protocol sections, produced after Claude has taken in the full protocol, checked it against guidance and flagged any inconsistencies. This workflow is recommended as a first pilot, under the name clinical trial protocol analysis, in Anthropic's Enterprise AI Transformation Guide for Life Sciences.